A toolset attached through the MCP connector on the Claude API can be deferred rather than loaded. Anthropic compared both arms on August 19, 2026, using Claude Sonnet 5, a public GitHub MCP server and a 20-issue triage job. Deferral cost $0.56 per run against $0.70, a 20% saving, and each arm's three runs answered 17, 16 and 16 issues correctly. The arms behaved differently: these requests included no tool search tool, the deferred runs called none of the server's tools, and each loaded run called `issue_read` 3 or 4 times.